**Registering a local Managed Agents MCP server without the guided walkthrough**

Registering a local stdio server by hand ends with this command:

```bash
claude mcp add managed-agents -- bun --env-file="$PWD/.env" run "$PWD/src/server.ts"
```

Before it runs, `.env` needs a `CLAUDE_ENVIRONMENT_ID` line. The value is the ID printed when you create the environment:

```bash
ant beta:environments create --transform id --raw-output < environment.yaml
```

Authentication comes before both, through `ant auth login` or an `ANTHROPIC_API_KEY` in `.env`. This sequence is the manual stdio setup for `managed-agents/mcp-server-typescript`, the Claude Managed Agents TypeScript MCP server in anthropics/claude-quickstarts.